**The 8 MiB limit on MCP tool results**

MCP tool results on a self-hosted Claude Managed Agents server have a size limit of 8 MiB. A result that goes over this limit is refused. The model doesn't see the content that the MCP tool produced; what it reads in place of the result is an error.